`ZoomMtg.BreakoutRoom.assignUserToBreakoutRoom` puts a participant into a breakout room in the Zoom Web SDK, taking the room as `targetRoomId` and the participant as a numeric `userId`. In the Breakout Rooms reference of the Zoom plugin for Claude, it comes second: the example first calls `ZoomMtg.BreakoutRoom.getUnassignedAttendeeList`, whose results appear in `response.result.unassignedAttendeeList`.

```javascript
// Get unassigned attendees first
ZoomMtg.BreakoutRoom.getUnassignedAttendeeList({
  success: (response) => {
    const unassigned = response.result.unassignedAttendeeList;
    console.log('Unassigned:', unassigned);
  }
});

// Assign user to a room
ZoomMtg.BreakoutRoom.assignUserToBreakoutRoom({
  targetRoomId: 'room-id-here',
  userId: 12345678,
  success: (response) => console.log('Assigned:', response),
  error: (error) => console.error('Error:', error)
});
```